`models` tells a caller of Claude's Rate Limits API which model strings count against a group's limits. On `model_group` entries it names every model ID and alias in the group, so any model string can be traced to its group. On other group types its value is `null`. A sample `Claude Opus 4.x` entry shows this list:

```json
"models": [
  "claude-opus-4-5",
  "claude-opus-4-5-20251101",
  "claude-opus-4-6",
  "claude-opus-4-7",
  "claude-opus-4-8"
]
```